Some automation should never run on a timer. It should start only when another system calls an endpoint, or only when the right event happens in a GitHub repository. Claude Code covers both cases with no time-based cadence at all: attach just an API trigger for endpoint calls, or just a GitHub trigger for matching repository events. The research preview feature that handles this is still called a cloud scheduled task, even when no schedule is set.